A security analyst reviewing a fleet of laptops notices that a second executable starts whenever staff begin working in Claude, and he wants to know what it is before writing any rules about it.

That program is the agent helper of Claude Desktop on third-party (3P). It is a signed binary, and the app runs chats, tasks, and Code sessions through it. Claude Desktop launches the helper when a user works in the Claude tab or the Code tab.

Where he finds it depends on how the app was installed. Normally, Claude Desktop keeps the helper under its user-data directory. The exception is the Windows offline installer: on devices set up that way, the helper sits inside the installed app package instead.